Even a simple rename or new description can require more than one field when editing a workload identity federation rule in the Claude API. This happens for an existing rule on a well-known shared issuer (GitHub Actions, GitLab, Buildkite, Terraform Cloud, Google) whose stored conditions do not pin a tenant. Because the tenant check runs again at each update, the request must also carry conditions that conform, such as a subject prefix like `repo:YOUR_ORG/...`. They go in the `match` parameter of the beta Update Federation Rule call.